Planning to keep Transcripts (readable copies of prompts and responses) and Safety Cases out of your own bucket works on Claude Platform, where the Enterprise Frontier Safeguards (EFS) beta treats that as optional. The plan fails where EFS demands a customer-owned bucket for those two as well as for encrypted Sealed Safety Data. That stricter rule applies on Claude Models on Google Cloud (Anthropic managed).